**When paying for speed is worth testing**

A speed option that costs extra earns a place in a Claude API latency sweep if the per-task cost limit has room for it, or if the user wants to know its benefit. It also qualifies when an offsetting saving, a smaller model for example, might hold the total per task under the limit. Failing all three, it goes untested and is reported with its price as above the cost limit. These are the conditions for adding fast mode beside model, effort and thinking in a measured latency search on an eval.